With forced `tool_choice` returning a 400 error on Claude Fable 5.2, a mandatory tool call has to be requested in words. Editing the `system` prompt to add those words would invalidate thinking blocks sent back afterward. Appending avoids that: right after the newest `user` turn, add text that identifies the tool, marks the call as required this turn, and directs Claude to begin its reply with it. Prompt cache hits and thinking blocks for earlier turns are preserved. The vehicle is a mid-conversation system message, available on some platforms only.